**Organization settings > API in claude.ai**

**Organization settings > API** is the claude.ai page where the key for the Claude Tag API is created. It is also called the API settings page, and its address is https://claude.ai/admin-settings/api-access. The person who creates the key there is the organization's primary owner, and the result is an Enterprise Admin API key. Keys made in the Claude Console don't work with this API, which is in beta and open to Claude Enterprise organizations only.